The `cold-start-interview` skill belongs to the product-legal plugin in Anthropic's GitHub repository anthropics/claude-for-legal, and it sets the plugin up for a new user. Its opening lines tell the user that product counsel is the practice where legal is closest to the company and the one that changes the most from place to place. The script then states the consequence directly: "I need to learn what 'risky' means here before I can tell you whether something is risky."